# Notice to Gateway Maintainers: Tell the Agent Team Before You Change Tools

Our agents run on Claude Managed Agents, in beta on Amazon Bedrock, and get their MCP tools from the Amazon Bedrock AgentCore Gateway that you maintain. Your changes can affect the agents' tool controls without producing an error, so please read how the two sides connect.

**How names are built.** A target is whatever sits behind the gateway, such as an AWS Lambda function or our own MCP server. The gateway exposes each of a target's tools as:

```
<target>___<tool>
```

The separator is three underscores. The `search_tickets` tool on the `tickets` target is exposed as `tickets___search_tickets`.

**Why the agent side cares.** An agent's MCP toolset has `configs` (C#, Go: `Configs`) entries that disable individual tools or give them their own permission policy. An entry applies only when it carries the exact gateway name. An entry called `search_tickets` doesn't apply to `tickets___search_tickets`.

**Why we can't spot a mismatch from the agent alone.** A name that matches no tool raises no error, and the entry still shows when we read the agent back. Meanwhile the tool follows the toolset's `default_config` (Java, PHP: `defaultConfig`; C#, Go: `DefaultConfig`). Two things can go wrong:

- A tool we meant to disable can stay enabled.
- Under the `auto` or `always_allow` policy, a call we meant to hold for approval can run without it.

**What we ask.** Message us whenever the gateway's targets or tools change. We will compare every entry name with the gateway's tool list again and update the agents where they differ.